After a week of trying out two competing products, Aisha, a junior product manager, has pages of notes and no layout for showing her director how they stack up against her own product.

The competitive-brief skill in Anthropic's product-management plugin supplies a comparison matrix template:

```
| Capability Area | Our Product | Competitor A | Competitor B |
|---|---|---|---|
| [Area 1] | | | |
|   [Feature 1] | Strong | Adequate | Absent |
|   [Feature 2] | Adequate | Strong | Weak |
| [Area 2] | | | |
|   [Feature 3] | Strong | Strong | Adequate |
```

The columns are Capability Area, Our Product and one column per competitor. A capability area is a buyer-facing group of features; its row has empty cells, and the individual features sit in rows beneath it. Each feature cell holds a rating such as Strong, Adequate, Weak or Absent. Aisha replaces the bracketed names and fills in a rating for every product.